Claude Duet (research preview) is a standalone app for iOS and Android. People who don't have access yet join a waitlist. When a person's turn comes, they open the invitation email on their phone, follow the setup steps for iPhone or Android, and sign in with the Claude account that they already use. On a computer, Claude Duet opens on the web at claude.ai.